Podcast hosts use an interview-prep app to get briefed on upcoming guests. The briefs miss anything the guest did recently, and when a host pastes a link to the guest's latest essay, the app relies on a home-made scraper that keeps breaking.

Two server-side tools on the Claude API address these gaps. Web search serves information past Claude's training cutoff, such as news, current events and recent docs. Web fetch serves the content of a specific URL, like the pasted essay. In both cases Claude issues the query or the URL, Anthropic executes it, and the results come back with citations that a host can follow before recording.

Because server-side tools run entirely on Anthropic infrastructure, the developer only declares them in the request's `tools` parameter. The scraper is no longer needed.